**Q: With summarize compaction in Claude's beta Messages API, I figured there's no threshold to set and it just runs when I send it. Correct?**

Correct. `BetaSummarizeCompaction`, which compacts the whole conversation into a signed `compaction` block, has no trigger and no pause flag. Sending the parameter is what causes the compaction, so the timing is decided by which request you include it in. Nothing is sampled after the `compaction` block either, meaning that the response holds the block alone and no further model output follows it. To continue the conversation, make a later request that sends the block back first in `messages`, replacing the messages it summarizes.